The running result in Anthropic's Python async tool loop example tells Claude that a slow call has begun and has not finished. The function `start_tests` returns it once the work has been submitted to `executor`, a `futures.ThreadPoolExecutor()`, and stored in the `running` dict. The block goes to the Claude Messages API with the call's `tool_use_id`, a short message and `"status": "running"`.

```python
running[tool_use_id] = executor.submit(run_tests, package)
return {
    "type": "tool_result",
    "tool_use_id": tool_use_id,
    "content": f"Started the tests of {package}. They are still running.",
    "status": "running",
}
```